A support engineer at a call-center software firm is writing his first set of instructions for the Zoom plugin for Claude and has an empty file open. He doesn't know what belongs at the top.

The file is SKILL.md, the entrypoint of every skill directory, and the plugin's CONTRIBUTING.md (in anthropics/knowledge-work-plugins) shows its structure. It opens with YAML frontmatter, a metadata block between `---` lines, holding a `name` and a `description`. The description runs 1-3 sentences and includes when to use the skill. A title heading follows, then content that follows the template in PLAN.md:

```markdown
---
name: skill-name
description: |
  Brief description (1-3 sentences).
  Include when to use this skill.
---

# Skill Title

[Content following the template in PLAN.md]
```

He replaces `skill-name` and the title with his own, and checks that the description states the circumstances in which the skill applies.